**My Admin API key should work for reading a Cowork transcript, right?**

It won't: an Admin API key (`sk-ant-admin01-...`) gets a 403 on the Claude Compliance API's session endpoints. A Claude Enterprise organization needs a Compliance Access Key with the `read:compliance_user_data` scope. For a local session (one that ran on the user's machine, such as Cowork in Claude Desktop), add `/messages` after the session ID:

```bash
curl --fail-with-body -sS \
  "https://api.anthropic.com/v1/compliance/apps/sessions/local/clls_01HxKpLmNoPqRsTuVwXyZaBc/messages" \
  -H "x-api-key: $ANTHROPIC_COMPLIANCE_ACCESS_KEY" \
  -H "anthropic-version: 2026-10-21"
```

Three top-level fields come back. `session` is an envelope with the session's metadata, `data` is the paginated array of messages, and `next_page` is the cursor for the following page. The text in `data` is unmasked, so treat it as sensitive.